**`claude-sonnet-5` and `claude-haiku-5-5` as advisor tool executors**

`claude-sonnet-5` and `claude-haiku-5-5` can each act as executor (the request's top-level `model`, which generates most tokens) with the beta advisor tool in the Claude API. The advisor they consult, set as the tool's `model`, must be one of `claude-mythos-5-2`, `claude-fable-5-2`, `claude-mythos-5-1`, `claude-fable-5-1`, `claude-mythos-5`, `claude-fable-5`, `claude-opus-5-6`, `claude-sonnet-5-6`, `claude-opus-5-5`, `claude-opus-5`, `claude-opus-4-8`, `claude-opus-4-7`, `claude-sonnet-5-5`, `claude-sonnet-5` or `claude-haiku-5-5`. Neither executor accepts `claude-opus-4-6` or `claude-sonnet-4-6` as advisor. A valid definition for both:

```json
{
  "type": "advisor_20260301",
  "name": "advisor",
  "model": "claude-opus-4-7"
}
```